`cannot_sign_out_privileged_member` is a sign-out error in the Claude platform's beta organization Users API with HTTP status 403, and it concerns OAuth tokens. It means this OAuth token cannot sign out a membership admin, or a member whose roles grant owner, user management, or identity and access management.

```
error_code: "cannot_sign_out_privileged_member"
```